Titles and summaries compete for the same spot in a Claude Messages API thinking block. When thinking titles (beta, streaming only) are on, they occupy the place of the summary, so a single request delivers one kind or the other and never both. Titles fit an interface that needs a status line while Claude reasons. A thinking summary is the choice for showing the reasoning itself. Progress updates serve a third case, where only the notes between tool calls should appear.